**Two families of cost levers on Claude Platform**

Cost and intelligence are often described as a frontier, where more of one is paid for with the other. A workload can also sit below that frontier and pay more than its quality requires. Claude Platform's cost controls fall into two families that match these two situations.

*Free wins* reduce spend and leave output quality where it was. They are prompt caching, token hygiene (trimming tokens a request doesn't need), auditing a prompt against the model actually in use, and batch processing. *Tradeoffs* move along the frontier by exchanging cost for intelligence. They are model choice, effort level, output caps and session budgets, an elapsed-time clock, and multimodel architectures.

Prompt caching is the free win to enable first, and it was usually the largest lever in Anthropic's measurements. By default, each turn of an agentic task sends the system prompt, the tool definitions and every earlier turn again, so cost rises with roughly the square of the number of turns.

Two free wins carry caveats. Batch processing halves the price, but only for work that can wait up to 24 hours: the 50% discount is paid for in latency. Context editing belongs to token hygiene, yet it did not save money in the two runs Anthropic measured. It cost more than it saved on the short run and made no difference on the long one.

A workspace spend limit stands behind both families as the backstop. When an agent loop produces a few very costly runs, pair that limit with a Claude Managed Agents session budget. The budget amount is expressed in cents, so "500" means $5.